When should a hand-written Go agent loop execute the tool calls in a Claude response? Only when the response stopped for tool use, because any other stop can cut a tool call off. The Anthropic Go SDK exposes the reason as `resp.StopReason`, and the constant that permits running tools is `anthropic.StopReasonToolUse`. The same comparison serves as the loop's termination check, once paused turns have been re-sent.

```go
if resp.StopReason == anthropic.StopReasonPauseTurn {
    continue // re-send; cap the number of resumes
}
if resp.StopReason != anthropic.StopReasonToolUse {
    break
}
// run tools here
```